**A file path that blocks a ZIP export**

One file with a path the Claude Compliance API cannot export is enough to stop a ZIP download of an Artifact version. This applies when the version has more than one file and the request to `GET /v1/compliance/apps/code/artifacts/{artifact_id}/versions/{version_id}` includes `multi_file_format=zip`. A client's retry logic should skip this failure, because the request should not be retried. It shows up as HTTP `422` with the error code `file_set_unavailable`.